At a fast-growing analytics company, administrator Omar tries to switch a paused Claude API key back on and gets an HTTP 400 response. The key ID is correct, and the key is disabled rather than archived or expired, so the failure puzzles him.

He opens the response body and reads `error.details.error_code`, where the Claude API's Enable API Key endpoint (`POST /v1/organizations/api_keys/{api_key_id}/enable`) reports its specific errors. The value is `org_api_key_limit_exceeded`. That code comes with status 400 and means the organization has reached its limit of active API keys. Enabling a key makes its `status` `active`, and the organization is already at its cap.

Omar should not confuse it with `workspace_api_key_limit_exceeded`, which is also a 400 but refers to the active-key limit of a workspace rather than of the whole organization.